**Q: Aren't "thinking" and "effort" two names for the same dial on the Claude API?**

They're related, but they describe different things. Thinking is an activity: the work that Claude does before it gives an answer. Effort is a setting with a wider reach, because it determines how many tokens Claude spends on the whole response. How often Claude thinks and how deeply it thinks are both part of that spending, which is why the two are easy to confuse. Changing effort can change Claude's thinking, yet effort covers the entire response and not only the thinking. Their values are separate too: `adaptive` is a thinking type and not an effort level.